**Is Claude feedback tied to your email address or other chats?**

By the time Anthropic uses a piece of feedback from a Claude Free, Pro or Max user, it is no longer linked to that person's user ID, such as an email address. Nor is it merged with the other conversations the person has had with Claude. Both practices apply to feedback given through the thumbs up/down button, and Anthropic's term for removing the connection to the user ID is de-linking.